Re-rendering the system prompt has three deliberate occasions under preserved thinking on the Claude API: a new conversation, a reset the user invokes, and a request after compaction that sends no thinking blocks. Everywhere else, models such as Claude Fable 5.2 and Claude Haiku 5.5 should receive the stored prompt bytes, because each `thinking` block's `signature` records the `system` text it was produced under. Declare each of these boundaries in the application's logs so that a prompt diff at that point is not taken for a bug.